A team whose Messages API code allots 10,000 tokens to Claude's reasoning cannot carry that number over when it rebuilds the workflow as an agent. Choosing a thinking token budget is possible on the Messages API alone. The number belongs to extended thinking, the deprecated setting made of `thinking.type: "enabled"` plus `budget_tokens`, which is not available in Managed Agents on Claude Platform. The replacement there is effort, configured on the model that the agent runs on.